**`-ExecutionPolicy Bypass` in Claude Code**

`-ExecutionPolicy Bypass` is the flag Claude Code passes when it spawns PowerShell for its PowerShell tool, which is in preview. The flag applies at process scope only, so `.ps1` scripts and module imports work on a default Windows install while the machine's policy is left unchanged. It does not override the Group Policy settings `MachinePolicy` or `UserPolicy`, which means enterprise policies continue to apply. To have Claude Code follow the machine's effective execution policy instead, set `CLAUDE_CODE_POWERSHELL_RESPECT_EXECUTION_POLICY=1`.